# Design note: keys that keep a Claude Desktop on 3P fleet current

An administrator of Claude Desktop on 3P (third-party mode) maintains the app build, the managed configuration, the exported telemetry and the plugins. Every key in this note works with the Admin Console.

**App build.** Seven keys in the Telemetry & updates category concern updates. `releaseChannel` names the release channel, `updateViaUpdatesHost` is "Check for updates on releases.claude.com", and `disableAutoUpdates` blocks auto-updates. Timing falls to two pairs of keys with similar names. One pair begins with `autoUpdater`: `autoUpdaterEnforcementHours` is the auto-update enforcement window, and `autoUpdaterIdleRestartHours` is the "Auto-update hold while Claude is in front". The other begins with `installedUpdate`: `installedUpdateEnforcementEnabled` is "Restart to apply installed updates", and `installedUpdateEnforcementHours` is the installed-update enforcement window.

**Managed configuration.** The same category has separate keys for the configuration itself. `configRecheckIntervalMinutes` sets the configuration re-check interval, and `relaunchEnforcementHours` sets the configuration relaunch window, which should not be confused with the update windows above. `disableLocalConfigCache` appears in the app as "Keep only your organization ID and restrictions on disk".

**Telemetry.** Also under Telemetry & updates are `otlpTracesEnabled` (Export traces), `otlpContentCapture` (Content capture), `otlpAttrMaxChars` (Telemetry attribute length limit) and `rateChatsEnabled` (Rate chats).

**Plugins.** These sit in a category of their own, named Plugins, with two entries. `allowedPluginMarketplaces` is shown as "Plugin marketplaces", and `orgPluginSettings` is shown as "Organization plugin settings".